Zero data retention (ZDR) eligibility for structured outputs with a raw JSON schema on Claude Platform is qualified. Prompts and Claude's outputs are not stored. The JSON schema is the only thing cached, for up to 24 hours since its last use, and restrictions apply to Covered Models. Strict tool use, enabled with `strict: true` on tools, falls under the same terms because it uses the same grammar pipeline.